**I turned Cowork off for our Claude for Government organization, but a few people say they still see it in Claude Desktop. Did the change fail?**

Not necessarily, so check their app version. Claude Desktop versions earlier than 1.30096.1 can still show Cowork while the setting is off, but they don't run its tasks.

The setting is **Cowork in Claude Desktop** on the admin portal's **Config** page, and it is on by default. It lets members hand Claude longer tasks, such as research, analysis, and drafting documents, which Claude works through on its own in Claude Desktop. Once it is off, members cannot continue the Cowork tasks they already have.